A tenant administrator at a parks department, whose address ends in the department's own domain, needs to prove to Claude for Government that the domain belongs to her agency. She does not control DNS herself; a colleague on the network team does.

The job is split between them on the **Domains** step of the setup wizard, which she opens with **Resume setup** in the web portal's tenant view. She begins with the agency domain that appears in her own email address. If it is not verified yet, she types it in and selects **Claim**, and the page displays a DNS record. She passes that record to the DNS administrator, who publishes it. After the record is live, she returns to the step and selects **Verify now**.